`/mnt/session/outputs/` is the sandbox directory whose contents Claude Managed Agents (beta) makes available through the Files API. Files the agent writes there are scoped to the session and can be listed and downloaded. Filtering by `scope_id` requires the `managed-agents-2026-04-01` beta header, which this Python SDK code passes explicitly:

```python
files = client.beta.files.list(
    scope_id="sesn_abc123",
    betas=["managed-agents-2026-04-01"],
)
content = client.files.download(files.data[0].id)
content.write_to_file("output.txt")
```